Skills in Claude execute inside a secure sandboxed computing environment, and one setting has to be on before a person can use them. Someone with an individual Free, Pro, Max, or Ultra account turns it on in Settings, while on an Enterprise plan it is the admin who controls it at the organization level. The setting goes by two names: "Create and edit files" and "Code execution and file creation".